**Waiting on a blocking call without waiting forever (Python)**

A Python application serving the Claude API bash tool (`bash_20250124`) has a `session` object whose `execute_command` method blocks until the command ends. Moving that call into a worker thread lets the caller give up after a set time. Giving up means sending `SIGKILL` to the process group, which holds the shell plus every process the command started, and then calling `session.restart()`. The example `execute_with_timeout` does this with a 30-second default; return its timeout message as an error `tool_result`.

```python
import concurrent.futures
import os
import signal


def execute_with_timeout(session, command, timeout=30):
    with concurrent.futures.ThreadPoolExecutor(max_workers=1) as pool:
        future = pool.submit(session.execute_command, command)
        try:
            return future.result(timeout=timeout)
        except concurrent.futures.TimeoutError:
            # The group is the shell and every process the command started
            os.killpg(session.process.pid, signal.SIGKILL)
            session.restart()
            return f"Error: command did not finish within {timeout} seconds"
```